Node 22.21 or later, or 24.5 or later, is required for Node's `fetch` to honour `NODE_USE_ENV_PROXY=1` and go through the Anthropic Sandbox Runtime (srt) proxy, and with earlier versions `fetch` disregards the proxy and fails. The same srt mode that sets this variable also hands commands their own `TMPDIR` beneath `/private/tmp`. Creating Unix sockets is permitted in that directory, which is where `tmux` starts its server. The mode is selected on macOS with the top-level setting `default: "allow"`.